A technology analyst writing a report on monitoring tools wants to know why one vendor settled on a particular AI provider and why it did not use a single model. Anthropic's Grafana case study addresses both points for Grafana Assistant, whose main models were Claude Sonnet 3.7 and Claude Haiku 3. According to the case study, Claude consistently demonstrated superior performance on the nuanced requirements of observability data, from understanding database queries to generating accurate visualizations. It also reported that working with a family of models proved particularly valuable, because Grafana Labs could optimize for deep technical analysis or for quick responses depending on the use case. These are the case study's claims, so the analyst attributes them to Anthropic in her report.